Lena organizes a regional cycling club through Zoom Team Chat. A ride was rained out, so an announcement she had queued for later must be cancelled, and she also wants to tidy the messages she saved for reference.

Two groups of Chat Messages operations in the Zoom Team Chat API cover this, as listed in `team-chat.md` from the Zoom plugin for Claude:

```
GET    /chat/messages/bookmarks            fetchBookmarks
PATCH  /chat/messages/bookmarks            addOrRemoveABookmark
GET    /chat/messages/schedule             listScheduledMessages
DELETE /chat/messages/schedule/{draftId}   deleteScheduleMessage
```

Saved messages are bookmarks. GET lists them, and a single PATCH operation on the same path handles both adding and removing a bookmark. Queued announcements are scheduled messages. GET lists them, and DELETE removes one, identified in the path by `draftId`. Lena's script calls these under `https://api.zoom.us/v2` after confirming each operation's scopes on Zoom's API Hub.